**Q: What's the outline of AI Fluency for Scientists?**

The Claude Academy course AI Fluency for Scientists (beta) organizes its 40 lessons into six sections:

1. Lay the groundwork
2. Give AI the context and goals it needs
3. Build good habits for working with AI
4. Learn to work agentically
5. Find the edge of Claude's evolving capabilities
6. Set benchmarks for the progress that matters to you

It moves from planning how to collaborate and what to share, through persistent context and seven working habits, to handing over whole workflows. It finishes with exploring how far AI can go today and building your own benchmark for new models.